Full content is a setting on a telemetry destination in Claude API tracing. Its reach grew on December 15, 2026, when tracing began to cover the OpenAI-compatible endpoint, `POST /v1/chat/completions`. From then on, a destination set to Full content also received the prompts and responses of requests to that endpoint. The requests themselves were traced with an `anthropic.chat.completions.create` span.